**Hitting a budget earlier than the discounted math predicted**

A company that grades practice essays has a discount on Claude. Its developer set a monthly budget in the Claude Console based on what the company expects to pay. Requests began failing while his own estimate of discounted cost was still under that amount. The grader runs on Claude Models on Google Cloud (Anthropic managed).

The behavior follows from how spend limits work. Once a limit that you set is reached, requests return the spend limit error. Spend is counted at list prices, before discounts, so the counted figure runs higher than the discounted cost.

The developer should work out the limit in list-price terms and set that value at `platform.claude.com/spending/spend-limits`. The essay grader should also handle the spend limit error, since that is what its requests receive when the limit is reached.